**We're tightening several Claude Managed Agents environments to `limited` networking this week. Which config mistakes get rejected outright with an HTTP 400?**

Watch for two.

The first concerns MCP servers. If the agent declares servers that the network policy does not allow, creating a session for that agent fails with a 400, and the error names the blocked hosts. Prevent it with `allow_mcp_servers: true`, or by adding each server's domain to `allowed_hosts`.

The second concerns `packages`. Using it without `allow_package_managers: true` makes the request fail with a 400, and putting the registry in `allowed_hosts` is not enough to avoid that.

Both flags default to `false`, so a policy that says only `"type": "limited"` is exposed to both failures unless you opt in.